**Someone told me Claude Desktop's Microsoft 365 tokens can last more than a day. Doesn't that mean a disabled account keeps its access until the token expires?**

It doesn't. Since Claude Desktop v1.49585.0 (2026-09-08), when `continuousAccessEvaluation` is `enabled` (the default) on the built-in Microsoft 365 entry (`"server": "microsoft365"`) of `managedMcpServers`, the bundled connector requests Microsoft Graph tokens capable of Continuous Access Evaluation. These live up to about 28 hours, but they are cut off within minutes when an administrator revokes sessions or disables the account. A further cutoff depends on your tenant: if it enforces a location or compliant-network Conditional Access policy, a token used from outside that network is also cut off within minutes. Setting `disabled` keeps standard one-hour tokens.